A certificate that is unexpired and signed by a registered CA can still be turned down if it names the wrong host. For an MCP tunnel on Claude Platform, which is in research preview, the proxy records Anthropic's rejection during inner TLS (the Anthropic-to-proxy TLS layer) as `tls handshake failed`. The name to look for is the wildcard `*.<tunnel-domain>`, and the certificate field that has to match it is the Subject Alternative Name.